Claude Tag, covering Claude in Slack, received three updates in the Claude Code 2.1.299 release (October 14, 2026). Claude gained the ability to delete a canvas it created in a channel when someone asks it to. It began correcting a message it got wrong by editing the message in place and adding a short "Edited" note, instead of striking through the old text. It also began joining channels with more than 100 members quietly, with no intro message.